A market-survey app written in Ruby has Claude return every answer in a fixed JSON format. When an interview runs long, the app reuses its usual request options to ask for a summary, and the API refuses the call.

The summary call is on-demand compaction (Claude API beta, header `compact-2026-09-04`, parameter `"compaction": {"type": "summarize"}`), and it returns only a `compaction` block. Controls that shape a reply would accomplish nothing there, so the API rejects them. The compaction request has to omit:

- `output_config.format`, which the Ruby SDK names `output_config.format_`
- `stop_sequences`
- `tool_choice` when its type is `any` or `tool`

One more parameter stays out: `context_management` cannot appear on the same request as on-demand compaction. The survey app should strip these options from the summary call only and go on sending its output format with ordinary interview turns.